**Search and reference chats**

**Search and reference chats** is a toggle under **Settings > Your Claude** in Claude Desktop on third-party (3P), version 19.56994.0 or later. When a user turns it off, Claude's search of other sessions and its list of tasks both stop in that user's chats and tasks. Administrators leave the choice to users by keeping `mcp__session_info__list_sessions`, `mcp__session_info__read_transcript`, and `mcp__session_info__conversation_search` out of `disabledBuiltinTools`. With the toggle off, Claude in a thread still reads its project chat and that chat's other threads (20.12914.0 or later), and Claude in a chat still opens and changes other sessions' live artifacts, designs, and slide decks (20.3155.0 or later).